**How should the Deny statement be written so that only our ZDR workspace loses uploads and batch submission? Platform is Claude Platform on AWS.**

Put the workspace's ARN in `Resource` and deny the two create actions:

```json
{
  "Version": "2012-10-17",
  "Statement": [
    {
      "Effect": "Deny",
      "Action": [
        "aws-external-anthropic:CreateBatchInference",
        "aws-external-anthropic:CreateFile"
      ],
      "Resource": "arn:aws:aws-external-anthropic:us-west-2:123456789012:workspace/wrkspc_01AbCdEf23GhIj"
    }
  ]
}
```

Swap in the region, account ID and `wrkspc_...` ID of your Zero Data Retention (ZDR) workspace. Attach it next to an Allow policy, for example `AnthropicInferenceAccess`, because a Deny alone gives the principal no permissions. It covers creation only: getting, listing and deleting files, and getting, listing, canceling and deleting batches, aren't denied by this statement.